Tool count is something to hold down when building requests for the Claude API. Tools are the functions that an application defines for Claude to call, and too many of them can confuse the model, so the recommendation is to keep the set focused. A travel assistant that only answers questions about conditions at a destination might be given `get_weather` and little else, while an unrelated `send_email` function stays out of the request.